**Every Compliance API call takes a key, so opening a flagged message does too?**

*Our script loads one key from the environment and reuses it everywhere.*

Flagged messages are the exception. To read a flagged message through Claude's Compliance API, you use an access token instead of a key, so a Compliance Access Key or an Admin API key is the wrong kind of credential for that step. Your script needs a second authentication path.

Keys remain the credential for the rest. The Activity Feed accepts any key with the `read:compliance_activities` scope, the Safety Case endpoints accept some Compliance Access Keys and Console Admin API keys, and the remaining endpoints require a Compliance Access Key carrying the relevant scope.